A developer who wants to tune the token spending of Managed Agents on a platform other than the Claude API has three listed choices: Claude Models on Google Cloud (Anthropic managed), Claude Platform on AWS and Amazon Bedrock. On the Google managed variant of Claude Models on Google Cloud, on Amazon Bedrock (bedrock-runtime), and on Microsoft Foundry whether hosted on Anthropic or on Azure, the Messages API is the only API listed for this control. The control is the effort parameter.